Marcus, a junior investment banker, has a client meeting coming up. Before it, he needs a list of companies worth approaching, a comparison against similar businesses, and a first draft of the presentation his managing director will carry into the room.

Those three jobs are what Pitch builder covers. It is one of Anthropic's ten pre-built agent reference architectures for financial services, in the research and client coverage group. Pitch builder creates target lists, runs comparables, and drafts pitchbooks for client meetings.

As a reference architecture, it is a template that packages the skills, tools, and data connections the workflow needs, and Marcus's bank can customize it to its modeling standards, data sources, and review steps. It can run as a plugin in Claude Cowork and the Microsoft 365 add-ins, or via Claude Managed Agents. Marcus still reviews, iterates on, and approves the draft before it moves downstream.